**File inventory: what `mcp-tunnel/data/` holds and which files change at renewal**

A Docker Compose deployment of MCP tunnels on Claude Platform (research preview) keeps its TLS material under `data/`. This table describes the manual flow, in which you generate certificates with `openssl` and have no `setup` service.

| File | Role | During certificate renewal |
|---|---|---|
| `data/ca.crt` | CA certificate registered in the Claude Console | Reused, and the registration stays the same |
| `data/ca.key` | Signs server certificates | Reused |
| `data/tls.key` | Server private key | Reused |
| `data/tls.ext` | Extensions for the server certificate | Reused |
| `data/tls.crt` | Server certificate | Replaced |

Watching the expiry of `data/tls.crt` and renewing it in time is your job. From `mcp-tunnel/`, set `TUNNEL_DOMAIN` if the shell is fresh and sign a replacement:

```bash
export TUNNEL_DOMAIN=YOUR_TUNNEL_DOMAIN_HERE
openssl req -new -key data/tls.key -out /tmp/server.csr \
  -subj "/CN=${TUNNEL_DOMAIN}"
openssl x509 -req -in /tmp/server.csr \
  -CA data/ca.crt -CAkey data/ca.key -CAcreateserial \
  -out data/tls.crt -days 90 \
  -extfile data/tls.ext
```

With programmatic access, the setup component's `renew-cert` command does the renewal instead. Neither flow needs a restart, since the tunnel proxy polls the path in `tls.cert_file` and loads the new certificate. Token rotation is different and ends with a cloudflared restart.

Nothing here has to be issued per host. To add a VM, copy the entire `mcp-tunnel/` directory to it, set `TUNNEL_TOKEN`, and run `docker compose up -d`. The token is the value copied from the Console in the manual flow and `$(sudo cat data/tunnel-token)` in the programmatic flow, and it works on every replica along with the certificates.